**Commenting on an imported design or deck**

Sending Claude a comment from the page of an imported design or slide deck takes one step beforehand: continuing the imported chat or task that created it. The old comments are absent on the new device, since the move leaves them behind. Imported designs and decks show up under **Artifacts**, provided the administrator has Design and Slides turned on. Moving them this way, through an export from Claude Desktop on third-party (3P), requires 18.19841.0 or a later version on the old device and the new one.